Confirming that a US healthcare provider holds an active license is a job for the state licensing board, even when Claude has already found the provider's record. License numbers and license states in the CMS registry come from the providers themselves, and CMS cautions that receiving a National Provider Identifier (NPI) neither ensures nor validates licensure or credentialing. This limit applies to every record that Claude returns through the NPI Registry connector.